**Q: I'm drowning in meeting transcripts and ticket updates. What would the Unpaid Intern plugin actually do with all that, and where does the output end up?**

According to its Claude marketplace listing, Unpaid Intern takes four kinds of input: your meeting transcripts, docs, tickets and email. From those it produces a morning briefing, meeting prep, status updates, and follow-ups that carry owners and dates. As for where it all goes, the listing says the results live in plain files that you own. For a transcript specifically, the plugin's /debrief command turns it into decisions, follow-ups, a meeting row and sources.